A crossword publisher already runs clue-writing jobs through a queue that re-runs anything that fails, and it wants the queue alone to decide when to try again. One overnight job outside the queue, the weekly puzzle introduction, should be more persistent.

The `maxRetries` option in the Anthropic TypeScript SDK (`@anthropic-ai/sdk`) handles both needs. Its default is 2. Passing it to the `Anthropic` constructor sets the number for every Claude API request from that client, and `0` disables retries. Passing it in the second argument of a call, after the request parameters, configures that request only.

```typescript
const client = new Anthropic({ maxRetries: 0 });

await client.messages.create(
  {
    max_tokens: 1024,
    messages: [{ role: "user", content: "Write this week's puzzle introduction" }],
    model: "claude-opus-5-6"
  },
  { maxRetries: 5 }
);
```